**How can I tell who has finished a Claude Academy course versus who just signed up? And is the set of states fixed?**

Read `status.type` on each enrollment returned by the List Academy Enrollments endpoint (`GET /v1/organizations/academy/enrollments`, for Claude Enterprise organizations only). It shows how far the member got:

- `enrolled`: the member has enrolled.
- `in_progress`: the member has started a lesson.
- `completed`: the member has completed the course.
- `withdrawn`: the member has withdrawn from the course.

Don't write code that assumes only these four values can appear. Treat any status `type` that you don't recognize as not completed. In practice, count a completion only when `status.type` equals `completed`, and let everything else fall into the not-completed group.